Tired of manual upkeep, a site reliability engineer drafts a nightly job that would update his agents' network rules by itself. He uses the openshell-policy quickstart in anthropics/claude-quickstarts, where `agentpolicy promote` proposes adding grants that sessions were given and used, and `agentpolicy shrink` proposes removing starting grants that went unused. Each prints a diff of `policy.yaml`, and `--apply` writes it.

The quickstart's README says neither command belongs on a schedule with `--apply`. Both diffs call for a reader: a promotion changes what every later session starts with on the word of the sessions that asked, and a shrink can flag a rarely used rule, such as a monthly job's, as unused.

Two routes remain open to him. He can run the commands by hand, or have a job open a pull request with the diff.